An agent that connects to MCP servers through the Claude Messages API has to supply the server details again on each turn of a message thread (beta), because URLs and tokens for those servers are not kept with the stored conversation. A fresh authorization token for a server is acceptable on a later turn. Everything else in the server list must match what earlier requests of the thread sent. The request field that carries these details is `mcp_servers`.